`cwd` is the Claude Agent SDK option that sets a session's working directory. Pass a distinct value in the options of each session's `query()` call when sessions need separate directories; by default they inherit the application's. In TypeScript, import `query` from `@anthropic-ai/claude-agent-sdk` and consume it with `for await`:

```typescript
import { query } from "@anthropic-ai/claude-agent-sdk";

for await (const message of query({
  prompt: "Summarize the files in this directory",
  options: { cwd: "/work/session-a" },
})) {
  console.log(message);
}
```

The Python equivalent is `query(prompt=..., options=ClaudeAgentOptions(cwd="/work/session-a"))` from `claude_agent_sdk`, consumed with `async for`.